In a Spanish practice app, learners chat with a tutor persona for dozens of turns. The developer wrote a helper that walks the message list before each call, removes the previous turn's reuse marker and attaches a new one to the latest message. The helper keeps breaking.

Automatic caching, one of two ways to enable prompt caching in the Messages API, replaces it. A single `cache_control` field goes at the top level of the request. The system applies the cache breakpoint, the point up to which the prompt is cached, to the last cacheable block and moves it forward as the conversation grows. It is best for multi-turn conversations where the growing history should be cached automatically. In Python:

```python
client = anthropic.Anthropic()

response = client.messages.create(
    model="claude-opus-5-6",
    max_tokens=1024,
    cache_control={"type": "ephemeral"},
    system="You are a patient Spanish tutor.",
    messages=[
        {"role": "user", "content": "Hola, quiero practicar."},
        {"role": "assistant", "content": "¡Muy bien! ¿De qué hablamos?"},
        {"role": "user", "content": "De comida."},
    ],
)
```